To place typed text beside a label on a PDF form with no fillable fields, four edges of an entry box are needed, and each can be derived from the extracted label coordinates. The left edge is the label's x1 plus 5, leaving a small gap. The right edge is the x0 of the next label, or else the row boundary. The top matches the label's own top, while the bottom is either the row boundary line beneath or `label bottom + row_height`. These rules for text fields belong to Approach A, Structure-Based Coordinates, in FORMS.md of the pdf skill in anthropics/skills.